**`CallError` and `StreamError` in the Anthropic Rust SDK**

`CallError` is what a failed Claude API call returns in Rust, and `StreamError` is what a stream returns when it fails after starting. Both are in the root of the `anthropic` crate. `CallError::Api` matches every error response, `CallError::Timeout` a client timeout, and `CallError::Connection` a connection failure. `StreamError::Event` matches an error event in the stream, while `StreamError::Timeout` and `StreamError::Connection` are the mid-stream timeout and connection cases.

```rust
// err is a CallError
match err {
    CallError::Api(error) => { /* error response */ }
    CallError::Timeout(error) => { /* the SDK stopped waiting */ }
    CallError::Connection(error) => { /* connection failure */ }
    _ => {}
}
```